Solo and subagent setups were not scored entirely alike when Anthropic tested Claude Opus 5.5 with Claude Haiku 5.5 subagents on Claude Managed Agents in October 2026. One Claude Opus 5.5 `medium` solo attempt cut at three hours had no result and was dropped, but that cut meant failure for a subagent setup. Safety-check stops and turns refused by the platform's safeguard were failures too. A last category hit subagent setups alone, 72 of 2,010 attempts with the delegation prompt and 57 of those in one run, where the evaluation could not confirm its safety checks saw every step: voided attempts.